A tabletop role-playing companion in Python gets dice tools, scene-setting prompts and rulebook pages from a Model Context Protocol (MCP) server on the player's laptop. Its author has installed `anthropic[mcp]` (Python 3.10 or later) and needs to know what to import to pass all of that to Claude.

The Anthropic SDK's client-side MCP helpers, which convert MCP types to Claude API types, are four functions in one module:

```python
from anthropic.lib.tools.mcp import (
    async_mcp_tool,
    mcp_message,
    mcp_resource_to_content,
    mcp_resource_to_file,
)
```

The dice tools go through `async_mcp_tool`, which readies them for the SDK's tool runner. Each message of a scene-setting prompt goes through `mcp_message`. A rulebook page becomes a content block with `mcp_resource_to_content`, or a file object for upload with `mcp_resource_to_file`.